**Q: I don't want thousands of individual log lines. I want something like counts per service, or an average duration. Can Datadog's API compute that for me?**

It can, through `POST /api/v2/logs/analytics/aggregate`, which buckets logs by facet (a field such as `service`). The `datadog-api` skill's endpoint reference, in Anthropic's claude-tag-plugins repository, shows a body with three parts: `filter`, `compute` and `group_by`.

```
{"filter":{...},
 "compute":[{"aggregation":"count"}],
 "group_by":[{"facet":"service","limit":10,
   "sort":{"aggregation":"count","order":"desc"}}]}
```

For an average duration, the `compute` entry becomes `{"aggregation":"avg","metric":"@duration"}`. The aggregation functions are `count`, `cardinality`, `avg`, `sum`, `min`, `max` and `median`, plus the percentiles `pc75`, `pc90`, `pc95`, `pc98` and `pc99`.